# Worked example: extracting a sales lead with the Claude Ruby SDK

A sales team receives emails and wants each one reduced to four fields. Structured outputs, the Claude API feature that makes a response follow a JSON schema sent with the request, fits the job. In Ruby, a raw schema is simply a hash.

The schema describes an object. `name`, `email` and `plan_interest` are strings, while `demo_requested` is a boolean. All four appear in `required`, and `additionalProperties` is `false`, a setting that every object in a raw schema needs.

```ruby
client = Anthropic::Client.new

response = client.messages.create(
  model: Anthropic::Model::CLAUDE_OPUS_5_6,
  max_tokens: 1024,
  messages: [
    {
      role: "user",
      content: "Extract the key information from this email: " \
        "John Smith (john@example.com) is interested in our Enterprise plan " \
        "and wants to schedule a demo for next Tuesday at 2pm."
    }
  ],
  output_config: {
    format: {
      type: "json_schema",
      schema: {
        type: "object",
        properties: {
          name: { type: "string" },
          email: { type: "string" },
          plan_interest: { type: "string" },
          demo_requested: { type: "boolean" }
        },
        required: ["name", "email", "plan_interest", "demo_requested"],
        additionalProperties: false
      }
    }
  }
)

text = response.content.find { it.type == :text }.text
contact = JSON.parse(text)
p contact
```

Notice the nesting: `output_config` holds `format`, and `format` holds both `type: "json_schema"` and the `schema` itself. The constant `Anthropic::Model::CLAUDE_OPUS_5_6` selects Claude Opus 5.6.

Reading the reply takes two steps. The `find` call locates the block whose type equals the symbol `:text`, and `.text` returns its JSON string. `JSON.parse` converts that string to a hash:

```text
{"name" => "John Smith", "email" => "john@example.com", "plan_interest" => "Enterprise", "demo_requested" => true}
```

The keys are strings even though the schema was written with symbols, so the boolean is read as `contact["demo_requested"]`.